The ramp limit on the Claude API, which caps how fast an organization's token usage on a model can grow, is the sum of two parts. The first is the organization's highest per-minute usage of that model in the recent past, and the second is an increment called the step. In any minute, usage can reach up to one step above that recent peak. Successful growth therefore lifts the ramp limit, until it meets the organization's rate limit and climbs no further.